**Setting up, finding and reconfiguring environments**

Setting up an environment in the Claude API beta means sending its configuration in a POST to `/v1/environments` (Create Environment). Browsing environments, with pagination supported, is a GET to the same path (List Environments). When the ID is known, a GET to `/v1/environments/{environment_id}` fetches that one (Get Environment). Changing the configuration of an environment that already exists uses POST on the ID path, the operation called Update Environment.